Before recommending any literature tool to his colleagues, a research librarian at a biotech company asks one question first: how large is the collection behind it? A search can only return papers that the underlying collection holds.

For Elicit, a plugin on the Claude marketplace for searching and analyzing scientific papers, the listing answers him directly. It says the plugin gives access to "a corpus of over 125 million academic papers". A corpus is the whole body of texts that a tool draws on.

When he writes up his recommendation, he records the figure as more than 125 million, since the listing gives a lower bound and no exact count. He also attributes the number to Elicit's marketplace listing at claude.com/marketplace/plugins/elicit.